**We're rolling out Claude Tag to our marketing and support teams, and I was told connecting GitHub is a mandatory setup step. Is it?**

No, it isn't mandatory. Claude Tag only needs GitHub access if a team will hand Claude code work: branches, pull requests, review, or CI follow-up. If your marketing and support teams won't ask Claude for any of that, you can skip the GitHub setup. When a team does plan to give Claude code tasks, you link GitHub once for your Claude organization through the Claude GitHub App, which is Claude's own GitHub identity, and then choose which repositories Claude can use in each workspace and channel.